The `recruiting-pipeline` skill in Anthropic's HR plugin (repository anthropics/knowledge-work-plugins) declares its triggers in the description field at the top of its SKILL.md file:

```yaml
---
name: recruiting-pipeline
description: Track and manage recruiting pipeline stages. Trigger with "recruiting update", "candidate pipeline", "how many candidates", "hiring status", or when the user discusses sourcing, screening, interviewing, or extending offers.
---
```

Four quoted phrases are listed as triggers. The description also names four topics of conversation that should bring the skill into play: sourcing, screening, interviewing and extending offers.